A user trying out academic paper search in Claude could type "Search papers on retrieval-augmented generation and summarize the top 5." A health topic works as a starting point too, as in "Find recent studies on intermittent fasting and cardiovascular health." To add AI-generated columns to the results, the suggested wording is "Add columns for methods, population sample and findings." All three prompts are offered as examples on the Claude marketplace listing for SciSpace.